**I looked at Spara's plugin for Claude and assumed every tool is about agents, channels, leads, conversations or data fields. Is that the whole set?**

It isn't. The Spara plugin in the Claude Marketplace lists seven more tools outside those groups: `analyze`, `askQuestion`, `getPage`, `searchDocumentation`, `list_product_demo_features`, `list_voices` and `submit_feedback`. The naming style is mixed. `askQuestion`, `getPage` and `searchDocumentation` are written in camelCase, `analyze` is a single word, and `list_product_demo_features`, `list_voices` and `submit_feedback` use underscores like the rest of the plugin's tools. These seven belong to a total of 21 tools listed for Spara, a platform of AI agents for go-to-market teams.